**Proxy configuration sources: file and ConfigMap**

The proxy configuration of MCP tunnels on Claude Platform (research preview) holds fields such as `listen_addr` and `routes`. Its location follows the deployment method. Under Compose, the proxy reads the file `/etc/mcp-gateway/config.yaml`. Under Helm, it reads a rendered ConfigMap, which is populated from `gateway.config.*`.